**Q: Could an outside researcher get patient-level data from a trial whose protocol was written with Anthropic's clinical-trial-protocol skill?**

Possibly, with conditions. The data-sharing policy in the clinical-trial-protocol skill, from Anthropic's life-sciences repository, says deidentified individual participant data (IPD) may be available upon reasonable request after publication. Access is for qualified researchers, and the data is deidentified at the participant level.

Timing follows publication of the primary manuscript, typically 6-12 months after it. A data use agreement is required, and the request is submitted to the sponsor. The stated purposes are meta-analyses and secondary analyses, and the requester must specify a research question. The embargo before data is shared appears as a placeholder of "[X] months" after publication.